`joinVideoSession` is the Kotlin function that the Video SDK skill of the Zoom plugin uses to show how an Android app joins a video session. The plugin is partner-built and lives in the anthropics/knowledge-work-plugins GitHub repository. Declared as a `suspend fun`, the function takes a session name and a user name, then fetches a token, initializes the SDK, adds a session listener, joins the session, and starts video and audio, in that order.

```kotlin
suspend fun joinVideoSession(sessionName: String, userName: String) {
  val token = tokenApi.getVideoSdkToken(sessionName, userName)

  val initResult = videoSdk.initialize(initParams)
  check(initResult.isSuccess) { "SDK init failed" }

  videoSdk.addListener(sessionListener)

  val joinResult = videoSdk.joinSession(
    sessionName = sessionName,
    userName = userName,
    token = token
  )
  check(joinResult.isSuccess) { "Join failed" }

  videoHelper.startVideo()
  audioHelper.startAudio()
}
```